Detach, in the Claude Tag API (beta, Claude Enterprise organizations only), acts on one attachment of a Bundle, not on every route by which the Bundle reaches a Slack channel. A Bundle is a named set of access, and each attachment is a Bundle target. If the same Bundle is also attached to the channel's workspace, Claude retains the access in that channel after the detach. Checking where the Bundle is attached exposes such overlaps and supplies the Bundle target's ID.